A key made with only `read:project_tags` can send `GET` requests to Claude Enterprise's beta project tag endpoints, but `POST` requests need `write:project_tags`, and no scope can be added to an existing key. List what your integration will do before asking. Include `read:analytics` when the Analytics API will supply project IDs. Take that list to the primary owner of the organization holding the projects, who creates the Enterprise Admin API key in claude.ai.